**nf-core tools (optional) in the nextflow-development skill**

The nf-core tools are listed as optional in the installation guide of the nextflow-development skill, part of Anthropic's bio-research plugin. They install with pip:

```bash
pip install nf-core
```

The guide names three useful commands. One shows the available pipelines, one gives interactive parameter selection for the rnaseq pipeline, and one downloads rnaseq for offline use.

```bash
nf-core list                    # Available pipelines
nf-core launch rnaseq           # Interactive parameter selection
nf-core download rnaseq -r 3.14.0  # Download for offline use
```